**Q: As a buyer, I assume the claude-for-manufacturing supplier-caused flag lists the other possible causes so I can tell a narrow call from a clear one. Is that the idea?**

Yes. The flag, which `root-cause-capa` emits and `supplier-quote-request` consumes, has a required field called `competing_candidates`, a list of the other candidate causes and their standing. The contract's reasoning is that a determination that led among three near-equals is a different claim from one that was clearly ahead, and the buyer opening a sourcing action deserves to know which one it is. The worked example lists two rivals, including this one:

```yaml
competing_candidates:
  - "Operator print revision, ranked third. No evidence of uncontrolled prints in circulation."
```